Several steps into a database migration, Arjun realizes his Claude Code session is on a different model from the one he meant to use. His habit is to interrupt the work, switch models, and retype the whole request.

He can skip the interruption by sending `/model` while Claude is working. Claude Code does not queue this command. It runs as soon as it is sent, and it changes the model for the session. If Claude Code shows a cache warning, Arjun has to confirm it first. Claude Code then uses the new model from the next request it makes in that same turn, so the migration continues on the model he picked.

`/effort` has different timing, since a new effort level starts with the next message sent.